`room:write:admin` is a Zoom classic OAuth scope. The classic scopes reference in the Zoom plugin's oauth skill (partner-built/zoom-plugin in anthropics/knowledge-work-plugins) describes it as "View and manage all users' Zoom Rooms information". Its associated APIs include Add a Zoom Room, Delete a Zoom Room, Update a Zoom Room profile and Update Zoom Room settings. At account level it covers Update Zoom Room account profile and Update Zoom Room account settings. The list also holds Change Zoom Rooms app version, Use Zoom Room controls, Config Zoom Room Controller Apps and Delete a Zoom Room user device.